`DIR/round{r}_summary.md` is the running summary that the judge writes in round r of the math-proof plugin's siege skill, with `DIR` the run directory. The plan brief has the judge rewrite it from scratch each round and keep it under 6000 words. It replaces the previous summary, and later rounds and the final proof assembly rely on it to know what came before, so the judge must carry forward everything that is still relevant.